Kenji's weekly digest shows which of his company's Claude groups are new or recently changed. One morning the job crashes because its date parser was handed an empty value.

Each group returned by the Claude API's List Compliance Groups endpoint, `GET /v1/compliance/groups`, has two timestamps. `created_at` records when the group was created, and `updated_at` records when it was last updated. Both are strings in RFC 3339 date-time format, and either one can be null.

```json
{
  "created_at": "2025-03-12T18:22:41.123456Z",
  "updated_at": "2025-03-14T09:05:17.456789Z"
}
```

The fix is to test each field for null separately before parsing it as RFC 3339. Kenji can then sort new groups by `created_at` and changed groups by `updated_at`, and list groups that lack a timestamp on their own.